After merging two backends, a company that sells a menu translator and a staff-training quiz maker starts getting `403` refusals for a restaurant that pays for its own Claude usage. Support is about to ask the owner to approve again.

Look at the request first. In Claude Platform OAuth linked billing (beta), `user_profile_billing_not_authorized` means that no connection, the record tying a customer's Claude organization to one of your user profiles, lets the request bill the profile it names. The response gives no reason.

The request must name the profile that this restaurant linked. It must also authenticate as the operator service account of the app they linked through, or with that connection's access token. The quiz maker's service account is refused if the restaurant linked only through the translator. Correct the request, because a new connection doesn't fix a wrong one.